**Q: I compared two jobs on the Claude API. A multi-step refactor got plenty of thinking, and a language-detection label got barely any. Is something misconfigured?**

That split is what you should expect. Thinking, the work Claude does before answering, pays off most when the answer depends on a sequence of steps. Math, coding, analysis, and agent work are the typical cases, and a refactor belongs in that group. A lookup or a short label gains little from reasoning, and Claude thinks little about such requests. Detecting a language and returning its name is a short label, so sparse thinking there isn't a fault. Thinking does not improve every answer, and the benefit concentrates in step-dependent problems.